# Contributor Briefing: What `model-check` Consults and Which Tools It May Use

**What it is.** The anthropics/claude-cookbooks repository on GitHub, home of the Claude Cookbooks, defines a Claude command in the file `.claude/commands/model-check.md`. Its one-line description reads "Validate Claude model usage against current public models", and it applies that validation to the changed files of a pull request.

**Where its information comes from.** Two documentation pages on platform.claude.com are named, and each is used at a different moment.

The models overview page comes first. Claude is told to fetch the current list of allowed models from it ahead of checking any model reference:

```
https://platform.claude.com/docs/en/about-claude/models/overview.md
```

The model-deprecations page is for doubtful cases. The command separates older models that are superseded (still served, with a newer model in the same family) from those that are retired or deprecated. Whenever Claude cannot tell which of these describes a given model, it is directed to this address:

```
https://platform.claude.com/docs/en/about-claude/model-deprecations.md
```

**Which tools it lists.** The `allowed-tools` line in the command's front matter limits it to three Bash patterns, each built on the GitHub CLI's `gh pr` subcommands for pull requests:

- `Bash(gh pr view:*)`, for viewing a pull request
- `Bash(gh pr diff:*)`, for showing its diff
- `Bash(gh pr comment:*)`, for commenting on it

No other tool pattern appears on that line.